Ahead of a weekend hackathon on food-bank logistics, the organizer is writing a setup sheet so that teams can call Claude on arrival, whatever their language. She keeps guessing package names. Anthropic's client SDKs for Claude Platform each install from the language's usual registry:

| Language | Registry | Install |
| --- | --- | --- |
| Python | PyPI | `pip install anthropic` |
| TypeScript | npm | `npm install @anthropic-ai/sdk` |
| C# | NuGet | `dotnet add package Anthropic` |
| Go | pkg.go.dev | `go get github.com/anthropics/anthropic-sdk-go/v2` |
| Java | Maven Central | `implementation("com.anthropic:anthropic-java:3.27.0")` |
| PHP | Packagist | `composer require "anthropic-ai/sdk" "guzzlehttp/guzzle:^7"` |
| Ruby | RubyGems | `bundle add anthropic` |

Three details deserve a note on the sheet. The Go path ends in `/v2`. The PHP command installs Guzzle `^7` alongside the SDK. The Java entry is a dependency line naming version 3.27.0 rather than a shell command.